**I never listed `bash` anywhere in my Claude Managed Agents `tools`, so my agent doesn't have it. Correct?**

That reasoning fails if you included the built-in toolset with its tools on by default. `bash` is one of the tools inside `agent_toolset_20260401`, so it arrives with that entry instead of being listed separately. To create an agent without it, name it in the entry's `configs` array and disable it:

```json
{
  "type": "agent_toolset_20260401",
  "default_config": { "enabled": true, "permission_policy": { "type": "auto" } },
  "configs": [
    { "name": "bash", "enabled": false },
    { "name": "web_fetch", "enabled": false },
    { "name": "web_search", "enabled": false }
  ]
}
```

The first item is the one that removes `bash`, and the other two turn off the web tools. Send the entry in `tools` on `POST /v1/agents`, with the header `anthropic-beta: managed-agents-2026-04-01`.